**Could someone else's server pass as mine?**

Lena's warehouse app, written with the TypeScript Agent SDK, runs its own MCP server called `inventory` inside the app's process. A teammate points out that anyone can write a config file entry and call it `inventory` too. Lena considers giving her server a long, hard-to-guess name.

A secret name isn't needed. `McpServerProvenance`, the object describing the server behind an `mcp__*` tool, has a `source` field. The value `sdk` means an in-process server that the application itself registered. Only the SDK host application can register one, so a configured server never reports `sdk`, whatever its name. An `inventory` server defined in `.mcp.json` would report `project` instead.

```typescript
const isOurs = (server?: McpServerProvenance) => server?.source === "sdk";
```

She passes in `mcp_server` from a hook input or `mcpServer` from the `CanUseTool` options. These fields require Agent SDK v0.3.274 or later.